Claude Opus 5.6 removes two options for Messages API code that migrates from Claude Sonnet 5: thinking can't be disabled, and a tool call can't be forced. Its default effort is also lower than that of Claude Sonnet 5. These three differences are among the changes to handle when replacing `claude-sonnet-5` with `claude-opus-5-6`.